**Deleting text from the first message isn't really an edit, is it?**

*I'm only taking stored memory out of turn one of saved Claude conversations, nothing gets added. Surely earlier reasoning survives a removal?*

It doesn't. A replayed `thinking` block goes through a prefix check, which asks whether the conversation before the block is unchanged. Removing a file or stored memory from the opening message, or from `system`, changes it and invalidates all of the conversation's earlier thinking. On 2026-12-16 this was observed on the Claude API as a 400 with `prefix_mismatch_behavior` set to `"error"`.

For new conversations, deliver such text in a `tool_result` block from the start so that nothing needs moving. If you do move it in a running conversation, delete all earlier `thinking` and `redacted_thinking` blocks once, between tool rounds, and record the strip.